**`cmek` and `storage` arguments in the Python SDK**

`cmek` and `storage` carry the key and bucket settings when saving Enterprise Frontier Safeguards (EFS, beta) storage for a Google Cloud project. Inside them, `external_key_ids` and `buckets` are both keyed by region, such as `us`. The first argument is the number of the project that calls Claude. Leave out `cmek` if you didn't create your own key, and sign in with admin access before calling.

```python
client = anthropic.Anthropic()

controls = client.beta.organization.providers.google.projects.data_controls.update(
    "123456789012",
    cmek={
        "type": "enabled",
        "external_key_ids": {"us": "ekey_011CZkZFr7KpXc4nMgSvQh3w"},
    },
    storage={
        "type": "enabled",
        "buckets": {
            "us": {
                "project_number": "BUCKET_PROJECT_NUMBER",
                "bucket_name": "YOUR_BUCKET_US",
            },
        },
    },
)
```